**One IdP sign-in for enterprise-managed MCP servers**

Under enterprise-managed authorization (EMA), a single sign-in to the identity provider lets the MCP Inspector's experimental `mcpdo` client connect to EMA servers silently. A catalog entry has an `oauth.enterpriseManaged` setting, and one connect can override it to treat the entry as enterprise-managed. That override relies on the OAuth client ID and secret in the entry, which rules out ad-hoc targets. The override is `--ema`, and the sign-in is managed with `auth/ema-login`, `auth/ema-status` and `auth/ema-logout`:

```bash
mcpdo auth/ema-status
mcpdo connect my-server --ema
```